**Prompt caching in a multi-turn Messages API conversation**

Prompt caching is the Messages API feature that spares Claude from rereading the earlier part of a conversation from the start on every turn. A turn is one message from the user together with Claude's reply to it. Every new request carries the whole history again: all user messages and all of Claude's replies so far. After ten turns, most of a request is text that Claude already read on an earlier turn. With prompt caching in use, each turn becomes both faster and cheaper.